**Getting Claude onto the same dashboard as everything else**

Every service at a parking-payments company already reports to one observability platform through OpenTelemetry. The new Claude-based support agent is the exception, and on-call engineers read raw logs to follow it.

Claude Platform's OpenTelemetry support traces Messages API requests, tool uses and Managed Agents sessions with OpenTelemetry spans, the records that make up a trace. The spans come from two places.

SDK tracing happens in your application: the Anthropic SDK emits a span for each request it sends and each tool that its tool runner runs.

API tracing happens on the Claude API's side: it sends spans to your observability platform for each model request and tool use that the API runs.

The engineers use SDK tracing to see what their own process did and API tracing to see what the Claude API ran.